Scrolling container output in a terminal and copying it with a mouse is how a bicycle repair franchise's developer usually keeps logs. With an intruder suspected on the host, he needs something quicker.

The host runs a Claude Enterprise MCP tunnel under Docker Compose. In the compromise response, he runs this in the install's deployment directory:

```bash
(umask 077; docker compose logs --timestamps > ~/tunnel-logs.txt)
```

Next, `docker compose ls -a` shows whether other projects come from that same directory. Each one needs the command repeated with `-p <name>` placed before `logs`, and with another file name:

```bash
(umask 077; docker compose -p <name> logs --timestamps > ~/tunnel-logs-2.txt)
```

Log saving gets 1 minute at most. The files can hold sensitive data, and he copies them to a safe system as long as that doesn't delay stopping the stack.